A support team lead browsing Anthropic's oncall-kit repository on GitHub opened `test-fixtures/corpus/threads/INC-2038.md` and wondered whether she was reading about a real outage. She was not. The heading reads "INC-2038 — 2026-06-08 (FICTIONAL — test fixture)", and the file only imitates an incident-channel thread.

The invented thread runs through six parts in order:

1. **Alert:** `alerts-bot` reports `deploy-lag` firing at 08:31 and points to #ci-alerts.
2. **Acknowledgement:** an engineer, Priya Shah, writes "on it."
3. **Investigation:** she lists error rate by release tag, a diff of the release against the previous one, and canary results in the pipeline.
4. **Root cause:** "deploy lag on staging branch overnight."
5. **Fix:** "auto-recovered; noted."
6. **Resolution:** a note marked +11m says "metrics back to baseline. resolving."

Because the label marks the file as fictional, the lead treated it as sample data and not as an incident record.